**From laptop prototype to running service: setting up Claude ticket routing**

A ticket router built on the Claude API may start as a script on one developer's machine and later run as a service. The credential can follow that move, while the other prerequisites stay the same.

**Stage one: gather what the project needs.** Install the Anthropic SDK. Get access to the ticketing system that the support team already uses, and spend enough time in it to be familiar with it. Pull a sample of historical support tickets to test against.

**Stage two: learn what the router must decide.** Find out which criteria set the SLA (service level agreement) or service offering for a ticket, whether routing selects a support tier or product specialist, and how the team ranks tickets by priority. Do this before automating anything.

**Stage three: prototype on your own machine.** CLI sign-in is one way to obtain a Claude API credential for local work. A shortage of labeled data does not block this stage. Traditional ML demands massive labeled datasets, but Claude's pre-trained model can classify tickets effectively with just a few dozen labeled examples, meaning tickets tagged with their correct category. Data preparation therefore takes significantly less time and money.

**Stage four: run it as a service.** When the classifier moves off the laptop, Workload Identity Federation is a credential option suited to a service.

| Where the code runs | Claude API credential option |
|---|---|
| A developer's own machine | CLI sign-in |
| A service | Workload Identity Federation |